Certificate renewal in a Claude Enterprise MCP (Model Context Protocol) tunnel comes from scheduled runs of one component in the tunnel stack. That same component created the proxy's server certificate in the first place, along with the certificate authority (CA) that signed it, and used a setup token to add the CA to the tunnel so that Anthropic can verify the certificate. The component is `setup`. It calls the beta tunnel certificate API, except where the team supplies its own certificates.